**Writing alert rules today. I've got `tunnel_certificate_added` for our Claude Enterprise MCP tunnel. What am I missing?**

Four more Compliance API activities belong in the rule set, assuming the Compliance API is turned on for your organization:

| Activity | What changed |
| --- | --- |
| `tunnel_certificate_added` | A certificate authority (CA) was added |
| `tunnel_certificate_revoked` | A CA was revoked |
| `tunnel_token_minted` | A token was created |
| `tunnel_token_revoked` | A token was revoked |
| `tunnel_archived` | A tunnel was archived |

The two token activities cover both kinds of tunnel token, the connect token and the setup token.

Alerts are only part of the monitoring. Check the tunnel's CAs directly after setup and then on a schedule, comparing each install's CA fingerprint with **Certificates** on the tunnel's page.